Before a nonprofit's volunteer coordinator links Claude to the group's project system, she wants to know how broad the link is. Can it only look things up, or does it also cover creating and changing work items?

Her organization uses ClickUp, and the ClickUp connector in the Claude marketplace lists 24 tools, which are the named actions that the connector offers. Every tool name begins with the prefix "clickup_". Together they cover search, workspace hierarchy, tasks, comments, file attachments, bulk task operations, time tracking, lists, folders and tags. The names show both reading and writing: `clickup_get_task` and `clickup_get_folder` fetch items, while `clickup_create_task` and `clickup_update_folder` create or change them. She can therefore plan on a connector whose 24 tools go well beyond lookup.